**Q: Two things about Claude Code in VS Code: after I reload the window it carries on with what it was doing, and it locks the editor group it opens in. Can I control either?**

Both have settings, added to the VS Code extension in Claude Code 2.1.274 (September 17, 2026).

The first behavior is a feature from that release: the extension continues the step that a window reload interrupted and labels the continuation in the chat. The Claude Code: Continue After Reload setting turns it off.

For the second, the release added the `claudeCode.lockEditorGroups` setting. Editor groups are the panes in which VS Code arranges editor tabs, and this setting lets you stop Claude from locking the groups it opens in.